**`5xx` on a refresh: the outcome is unknown**

A `5xx` from `auth.claude.com` on a Linked billing refresh (Claude Platform OAuth, beta) means that the refresh might have worked, unless it is a `503` refusal with `retry-after` and top-level `"type": "error"`. A network drop after the request went out means the same. The response is to send the refresh token once more, right away. That second request has to be received within 30 seconds of the token's replacement. You can't observe that moment, so count from your first send and allow for travel time.